**Q: We're moving from Claude Opus 4.5 to Claude Opus 5.6. Our stream recovery puts the partial reply in an assistant message. That carries over unchanged, right?**

It doesn't. Your approach is the one for Claude 4.5 models and earlier: save everything received before the error, send a new Messages API request whose new assistant message begins with that partial response, and stream the remainder.

Claude 4.6 and later models, Claude Opus 5.6 included, keep the capture and resume steps but change the continuation request. The partial response goes in a user message with an instruction to continue:

```text
Your previous response was interrupted and ended with [previous_response]. Continue from where you left off.
```

With either method, tool use and thinking blocks cannot be partially recovered, so resume from the most recent text block. If the stream used structured outputs or strict tools, discard the partial output and resend the request.